Users of a wedding speech app stare at a spinner while Claude passes the whole draft as input to a save tool. The developer wants the text to show up as it is written and has faked it with a typing animation that plays afterward.

Fine-grained tool streaming fits this case, and its field is `eager_input_streaming`. The feature is generally available on the first-party Claude API, Claude Platform on AWS, Amazon Bedrock, Google Cloud Vertex AI and Microsoft Foundry.

Bedrock needs a closer look. Anthropic lists `eager_input_streaming` for all models there, yet older deployments have returned a 400 on the field: Claude Opus 4.5 and 4.6, Claude Sonnet 4.0 and 4.5, and Claude Haiku 4.5. If the speech app runs one of those on Bedrock, the developer should test a request with the field first and keep a version that omits it.